**I pictured `allowed_hosts` as purely a firewall for the Managed Agents container. Does it touch anything outside the container?**

Yes, it also binds two tools that don't run there. In Claude Managed Agents (beta), `web_search` and `web_fetch` run on Anthropic's servers, but when the environment uses `limited` (deny-by-default) networking, its `allowed_hosts` list applies to them. `web_fetch` returns an error result to the agent for a URL on an unmatched host, and `web_search` omits results from unmatched hosts.

The sharing works in the other direction too. A host that you add to `allowed_hosts` for the sake of these tools is also open to the sandbox. Environments with `unrestricted` networking and self-hosted environments do not limit the two tools.